Writing your own retry after a Claude refusal, and having it billed as though the second model had held the conversation all along, relies on a Messages API feature that is still in beta: fallback credit. The request has to ask for it with a header such as `fallback-credit-2026-07-01`. Headers of this kind open up experimental features and new model capabilities ahead of their arrival in the standard API, and Claude Platform calls them beta headers.